A bookkeeper wants something to happen when she tags a message as an invoice, not when it first arrives, and she also wants a recap every morning. She asks which moments can set off an automation.

Listeners in Anthropic's Email Agent Demo, the TypeScript files that react to email events, can use six event types:

```typescript
- "email_received"  // Most common - new email arrives
- "email_sent"      // User sends an email
- "email_starred"   // Email is starred
- "email_archived"  // Email is archived
- "email_labeled"   // Label added to email
- "scheduled_time"  // Time-based (cron) - requires scheduler setup
```

Her tagging case fits `email_labeled`, which fires when a label is added to an email. The morning recap fits `scheduled_time`, with one condition: it is time-based, using cron, and requires scheduler setup.